# Three failure points in the ticket-deflector skill

Anthropic's small-business plugin, published in the GitHub repository anthropics/knowledge-work-plugins, includes a skill called ticket-deflector, under which Claude drafts replies to customers for a business owner to send. A reference file, `small-business/skills/ticket-deflector/reference/gotchas.md`, describes the three edge cases where the skill is most likely to go wrong and gives a reason why each one matters.

**Matching the owner's voice.** The gotchas file locates the skill's value in replies that sound as though the owner wrote them. A bland corporate draft fails that test. The file's bad example opens with "Dear Customer," apologizes "for any inconvenience" and signs off "Sincerely, Customer Support". A draft of that kind gets rewritten from scratch, so the effort spent on it is wasted.

**Flagging data gaps inline.** A data gap is information that a reply depends on but that could not be found, such as a payment record. The file's illustration is a case in which PayPal has no matching transaction and the draft nonetheless says "your refund of USD 64.00 is being processed." The owner would then send the customer a false claim. For that reason, the file says, gaps must be visible at the point where they affect the message.

**Multiple PayPal transactions for one customer.** A simple lookup that takes the "most recent" transaction breaks when a customer has more than one order. The file warns that a customer with two orders, one refunded and one not, will break such a lookup and produce the wrong draft.

The first case costs the owner time in rewriting, while the second and third concern a draft whose content is false or wrong.